**Q: So here's my situation: my Zoom Meeting SDK app on Windows is the host, and participants may ask to record on their own machines. How do I see who's asking and say yes or no?**

As host, your listener receives `onLocalRecordingPrivilegeRequested(IRequestLocalRecordingPrivilegeHandler* handler)`, a callback of `IMeetingRecordingCtrlEvent`. The handler identifies the requester through `GetRequesterId()`, and you answer with `GrantLocalRecordingPrivilege()` or `DenyLocalRecordingPrivilege()`. The Zoom plugin's local recording example checks the pointer, logs the requester and leaves both answers commented out for your own logic:

```cpp
void MeetingRecordingCtrlEventListener::onLocalRecordingPrivilegeRequested(
    IRequestLocalRecordingPrivilegeHandler* handler
) {
    if (handler) {
        std::cout << "Recording privilege requested by user: " 
                  << handler->GetRequesterId() << std::endl;
        
        // Auto-approve (or implement your logic)
        // handler->GrantLocalRecordingPrivilege();
        // handler->DenyLocalRecordingPrivilege();
    }
}
```

Copied unchanged, that code neither grants nor denies the request.